The rollout script for a food-truck menu writer contains `sleep 600` with the comment "storage is ready by now." It runs just after a Claude Platform workspace that never had a bucket is pointed at one in the company's cloud account.

A fixed pause is the wrong check. The change is a switch to customer-owned storage, which Enterprise Frontier Safeguards (EFS, in beta) requires. It puts Sealed Safety Data (encrypted prompts, responses, and model reasoning) in a bucket that the company owns. For a new workspace, or one with no bucket, the switch usually takes effect within 10 minutes, but it can take longer.

The 10-minute wait belongs after an event. The script should first watch for the first new object to arrive in the bucket, however long that takes, then wait 10 more minutes before the move to production continues.